# Troubleshooting: the right chunk is missing from RAG results

**Symptom.** Your Retrieval Augmented Generation (RAG) application passes retrieved chunks to Claude, and the corpus does contain the answer, yet the chunk that holds it is not among the results.

**Possible cause.** Traditional RAG cuts documents into small chunks to make retrieval efficient. That is adequate for many applications, but problems can arise when an individual chunk lacks sufficient context once it stands alone.

**Measure first.** Assemble test queries and mark the "golden" chunk for each. Then compute Pass@k, which checks whether the golden chunk shows up in the first k documents retrieved for the query. This gives you a baseline to compare changes against.

**Fix 1: Contextual Embeddings.** Add relevant context to every chunk and only then embed it, meaning convert it to the vector representation used for similarity search. The Claude Cookbook guide "Enhancing RAG with contextual retrieval" (September 13, 2024) describes this technique. It tested the change on 248 queries, each with a golden chunk, over 9 codebases that had been split by a basic character-splitting mechanism. Pass@10 rose from about 87% to about 95% on that dataset.

**Fix 2: Contextual BM25.** If results still fall short, reuse the work already done. The chunk-specific context produced for Contextual Embeddings can also be used with BM25, a separate search method. The guide calls this Contextual BM25 and presents it as a hybrid search that improves retrieval performance further.

**Verify.** Rerun the same queries with the same k after each fix, so that the scores stay comparable with your baseline.